`shopping_agent_sdk` is the Python package in the `shopping-agent/runtime-agent-sdk` directory of Anthropic's `anthropics/commerce-agents` GitHub repository. It runs that repository's shopping agent, the customer-facing agent a business embeds in its app, on the Claude Agent SDK. Work is split between the two layers. The SDK handles the agent loop, caching and skill loading. The package contributes the static prompt, skills, tool contracts and executor, identical to those in the sibling `runtime-messages-api` directory, and adds a console.